# Explainer for AWS administrators: the parts of Claude Platform on AWS you control

Administrators who already know Amazon Bedrock tend to assume that any Claude product with AWS in its name works the same way. Claude Platform on AWS divides the work differently, and the division shows which tasks land on the AWS side.

What developers get is the full Anthropic platform through your AWS account: the Messages API, Agent Skills, code execution and beta features, with some feature limitations. The arrangement is a commercial integration for billing and access, and the Claude models themselves run on Anthropic-managed infrastructure.

These pieces are handled with AWS tools:

- **Authentication.** AWS provides this layer, using either SigV4 request signing or an API key.
- **Permissions.** Access control is IAM-based.
- **Payment.** Billing is integrated through AWS Marketplace.
- **Private connectivity.** AWS PrivateLink is supported for linking a VPC (your virtual private cloud) to the Claude Platform on AWS endpoint.

These pieces sit with Anthropic:

- **The inference stack.** Anthropic operates it. This is the central contrast with Amazon Bedrock, where AWS operates both `bedrock-mantle` and `bedrock-runtime`.
- **Inference data.** Anthropic is the data processor for the inputs and outputs of inference, whereas on the two Bedrock offerings that role belongs to AWS.
- **Terms of use for data.** Customers who use Claude this way are subject to Anthropic's data use terms.

AWS does still process some data on Claude Platform on AWS, namely the billing and identity metadata that the marketplace model involves.